Hoping to keep her research assistant lean, Amara configured the Claude API to drop old search results at a very low token count. Now her usage logs show cache writes on turn after turn where she used to see cache reads.

The cause is how context editing interacts with prompt caching. Context editing is the beta feature that prunes stale content from an agent loop, and its `clear_tool_uses` edit removes older tool results once the conversation crosses a token threshold. Each clear invalidates the prompt cache from the edited point forward, so a low trigger keeps breaking the cache. Amara should set the trigger high enough that clears stay infrequent. The Claude Cookbook's cost optimization notebook (August 9, 2026) used `"trigger": {"type": "input_tokens", "value": 150_000}` on an edit of type `clear_tool_uses_20250919`, and that run came out 12% cheaper than the unmanaged one.